A media group has a parent Claude Enterprise organization with a linked organization for each of its magazines. Henrik, in central IT, has been asking each magazine's administrator to email him plugin details. He already holds a `read:org_audit` key that was created for all of the parent's linked organizations.

He can read the records himself through the Claude Plugins API. The Get Plugin endpoint, `GET /v1/organizations/plugins/{plugin_id}`, has an optional `organization_id` query parameter. For a `read:org_audit` or `read:compliance_org_data` key created for all of a parent's linked organizations, it names a child organization to read instead of the one the key was created in. The value is the child's UUID or its `org_`-prefixed ID.

```bash
curl "https://api.anthropic.com/v1/organizations/plugins/$PLUGIN_ID?organization_id=$CHILD_ORG_ID" \
    -H 'anthropic-version: 2026-10-21' \
    -H "Authorization: Bearer $ANTHROPIC_API_KEY"
```

The `read:compliance_org_data` scope is accepted only while the Compliance API is enabled. A child where the Plugins API is unavailable returns a 404.